**Q: Finance flagged our Claude API bill, and my manager said "just shut the reasoning off." The model we use has thinking always on, though. What lever do I actually have?**

Effort is the lever. On a Claude model with thinking always on, lowering the effort level is how you reduce cost or latency, and `low` minimizes thinking:

```json
{
  "output_config": {"effort": "low"}
}
```

Shutting thinking off isn't available on these models: `thinking: {"type": "disabled"}` comes back as a 400 `invalid_request_error`. Leave the `thinking` field out of the request and the model uses adaptive thinking.

If part of your manager's concern is reasoning text appearing in responses, nothing has to be configured for that. Always-on models omit the thinking text by default.